**Stopping stale staged changes in the commerce-agents merchant agent**

Between the moment a merchant change is staged and the moment it is applied, the item's value can shift. Anthropic's commerce-agents guards against applying such an outdated change: if the value no longer matches what the change was staged against, apply refuses it and a note says to stage it again starting from the present value. The ledger detects the shift using a lookup for each item's current value, which `docs/backends.md` calls `live_value` and says to hand to the ledger at apply.